Calling the REST API directly, without an SDK, you can still learn why Claude Managed Agents (beta, header `managed-agents-2026-04-01`) could not refresh a user's OAuth token for an MCP server. Gather the ID of the vault that stores the user's credentials and the ID of the affected `mcp_oauth` credential, since the URL needs both. The object that comes back identifies itself with `"type": "vault_credential_validation"`. The request to send is `POST /v1/vaults/{vault_id}/credentials/{credential_id}/mcp_oauth_validate`.